Max output for Claude Opus 4.8 has two values, and the API in use determines which one applies. The synchronous Messages API caps output at 128K tokens. The Message Batches API permits up to 300K output tokens as a beta capability, and only when the request carries this beta header:

```
output-300k-2026-03-24
```

The higher ceiling therefore has two conditions: submitting through the Message Batches API and including the header.